**Restricting what else users install in Claude Code**

A person who runs a Claude Code plugin marketplace may want users to install from that catalog and nowhere else. Editing `marketplace.json`, the file that lists the marketplace's plugins, cannot achieve this, since none of its fields restricts other installs. The control is an allowlist of marketplaces, and it is configured through managed settings instead of through the catalog. The setting's name is `strictKnownMarketplaces`.